"View each open matter and next steps" is the heading of a legal artifact on Anthropic's Claude for legal teams page (claude.com/solutions/legal). A legal artifact is a ready-made template that teams can edit. The user brings two things: a matter list and recent activity. From these, Claude sorts each matter by stage and names the next step for it. It also flags three kinds of item: hearings, limitation dates, and offers that are about to run out.